`com.anthropic.claudefordesktop` is the domain in which Claude Desktop reads managed preferences on macOS. A configuration profile for Claude for Government sets its keys in that domain:

```xml
<key>bootstrapUrl</key>
<string>https://<claude-for-government-host>/gateway-api/user/bootstrap</string>
<key>disableDeploymentModeChooser</key>
<string>true</string>
<key>deploymentMode</key>
<string>3p</string>
```

The agency's own Claude for Government host replaces the placeholder. The management system should install this as a machine profile, meaning for the whole computer and not for one user account, and every key should stay in that single profile.